A managing partner at a regional law firm has been asked by her partnership committee to produce a plan for bringing AI tools to the firm's lawyers. She wants a document written for legal leaders that she can use to sketch the order of steps.

Anthropic published something aimed at this job on May 15, 2026. Its article "Deploying Claude across the legal industry" introduced a practical deployment guide for the legal industry, which Anthropic said it put together to help leaders chart their rollout of Claude. The article itself is short, listed at a three-minute read, and it summarizes what the guide contains: when to use which Claude product, new connectors, practice-area plugins, and a three-phase adoption roadmap. The partner would start with the May 15, 2026 article and follow its link to the full guide.